**Q: What if our business simply doesn't have one of the systems the anthropics/commerce-agents reference agents cover, and never will?**

Make it absent by turning off the matching `enable_*` switch on the role's config. That removes the system's tools (see `absent_tools()`) and its prompt lines on all three paths: the Messages API runtime, the Agent SDK toolset and the MCP server. The executor also refuses those tool names. Any skills that need the missing system are parked under `skills/_staged/`. After that, the prompt bytes are fixed for that deployment. This differs from a system that is merely not wired yet, where the backend method fails and the tool stays registered.